**Q: I registered `https://acme.okta.com` as my issuer for Claude API federation, since that's our Okta domain. Exchanges fail. What's wrong?**

The bare domain is missing a required path. An `issuer_url` mismatch is the most common Okta-side reason a Workload Identity Federation exchange fails. The federation issuer, the record that tells Anthropic which identity provider signs your tokens, needs a URL that includes `/oauth2/<auth-server-id>`:

```json
{
  "name": "okta-prod",
  "issuer_url": "https://acme.okta.com/oauth2/aus1a2b3c4d5e6f7g8h9",
  "jwks": { "type": "discovery" }
}
```

For the built-in default server, the path is `/oauth2/default`. The Okta org authorization server, whose token endpoint is `/oauth2/v1/token` with no server ID, cannot be used at all: Okta publishes no signing keys for its tokens, so external parties cannot validate them. Request tokens from a custom authorization server, which includes `default`.